**`/bin/bash` and the worker host**

`/bin/bash` must exist at exactly that path on any host running the `ant` worker, the process that executes tool calls for a Claude Managed Agents self-hosted environment (beta). The host runs Linux or macOS, and outbound HTTPS is the only network access the worker needs. On macOS the path resolves to the system Bash 3.2, which the worker's bash tool uses even after a newer Bash is installed with Homebrew. A macOS host must also be prepared first if sessions will use memory stores.